**Restricting tokens to named staff, step by step**

A charity's identity administrator wants only chosen staff to reach the Amazon Bedrock role behind Claude for M365 (Bedrock direct path). She requires assignment in the Microsoft Entra admin center:

1. Under Enterprise applications, she searches for the application ID in the role's trust policy. Anthropic's is `c2995f31-11e7-4882-b7a7-ef9def0a0266`, listed only after consent.
2. Under Permissions, she confirms admin consent for everything users need, including Microsoft Graph consent for Outlook. Users cannot consent for themselves once assignment is required.
3. Under Users and groups, she adds everyone who uses the add-in. Assigning a group requires Microsoft Entra ID P1 or P2, and members of nested groups are not included.
4. Under Properties, she sets "Assignment required?" to Yes and saves.

The setting covers every sign-in through the application, not only Bedrock.